**Mapping error codes to alerts: is a key failure an auth error?**

*I'm writing the error table for our Plugins API wrapper (Claude Enterprise). We bring our own encryption key. If it goes offline I expect a 401 or 403, so I filed it under "credentials". Correct?*

File it elsewhere. When your organization's customer-managed encryption key is unavailable, the Plugins API reports it with one of two `error_code` values, and both arrive with HTTP status `400`:

| `error_code` | Status |
| --- | --- |
| `cmek_key_disabled` | 400 |
| `cmek_key_network_blocked` | 400 |

Other codes, such as `scan_failed` and `unsupported_charset`, share status `400`, so match on `error_code` to tell them apart. The affected requests can also return `503`. New codes might be added, and you should treat one you do not recognize the way you treat its status.